**I'm going through the PowerPoint XML Reference in the pitch-deck skill of anthropics/financial-services. Which topics does it cover, and I assume the orange in the examples is the palette I'm supposed to use?**

The orange is not a required palette. Color values in the examples, such as `E67E22` and `D35400`, are placeholders, and the reference tells you to replace them with your template's brand colors. A line like `<a:srgbClr val="E67E22"/>` should therefore end up carrying your own hex value.

As for topics, the Pitch Agent's PowerPoint XML Reference lists seven: table implementation, arrow shapes, text boxes, shapes with fill, image insertion, connector lines and unit conversions.